**Q: After Terraform creates my Bedrock memory store with the Anthropic provider, I attach it to a session using the `memstore_` value, not the name I gave it. Have I got that right?**

You have. The read-only `id` attribute of `anthropic_beta_bedrock_memory_store` is the store's unique ID, in the form `memstore_...`, and it is the value used to attach the store to a session. Stores are attached via the session's `resources[]`.

The `name` plays a different part. Names don't have to be unique, and the name is what the agent is shown in sessions that attach the store. Because `id` is read-only, you read it from the resource instead of setting it in your configuration.